Four fields define a TRES Finance rollup rule, which consolidates repetitive sub-transactions: wallet id for `internalAccountId`, asset key for `assetId`, platform, and balanceFactor (direction). Getting all four without guessing from names or symbols means grouping sub-transactions on those dimensions, with a count and an average fiat value per group:

```graphql
groupBy: ["belongs_to", "asset", "platform", "balance_factor"],
aggregations: [
  { field: id, function: COUNT, alias: "count" },
  { field: fiatValue, function: AVG, alias: "avgFiat" }
]
```

The values come back in `groupKey`, read through `groupedAggregations { groupKey results { alias value } }`. The tres-rollup-rules skill in the TRES Finance plugin for Claude Code names this query `GroupByKey`.